`processing_status == "ended"` is the exit condition for polling a Claude Message Batch in Python. A `while True` loop calls `client.messages.batches.retrieve(batch.id)`, breaks once the status is `"ended"`, and sleeps otherwise. Anthropic's end-to-end example for the Python SDK pauses with `time.sleep(10)` between checks, and it reads the batch's results only after the loop has exited.

```python
import time

while True:
    batch = client.messages.batches.retrieve(batch.id)
    if batch.processing_status == "ended":
        break
    time.sleep(10)
```